A cell biologist at a HIPAA-enabled institute tells Anders, an Owner, that she needs to explore gene expression interactively, leave comments and edit her paper in LaTeX. Anders remembers those organization switches being on last month and plans to skip checking them.

He should check, because applying the unified HIPAA configuration can turn off both **Skills** and **Artifacts**. When setting up Claude Science (beta) in a HIPAA organization, an Owner confirms that **Skills** is on in **Organization settings**. For interactive viewers, comments and the LaTeX editor, the Owner also confirms that **Artifacts** is on.

Before turning either on, Anders reviews what the organization's Business Associate Agreement (BAA) covers. Claude Science itself isn't covered under the BAA, so protected health information must stay out. He then selects **Set up** in **Organization settings > Claude Science**.